Before promising automated pull request reviews to his developers, an IT director wants a list of the organization settings that would rule the idea out. His company is on a Claude Enterprise plan and keeps its code on GitHub, so the basic requirements are met.

The feature he is evaluating is Code Review, offered on Team and Enterprise plans, and he has four points to check. Organizations with Zero Data Retention enabled can't use it. Neither can organizations that have the HIPAA configuration applied. Code Review is also not covered under Anthropic's Business Associate Agreement (BAA). Finally, it isn't yet available to organizations that use customer-managed encryption keys (CMEK).

He should compare these against his Claude organization's configuration first, and only then ask an Owner or Claude Ship admin to begin setup.